A sports-app developer needs Claude to read live score pages without getting a stored copy. She would also like leaner responses when code processes the fetched pages. Her request currently declares `web_fetch_20260209`.

The answer depends on which version of the Claude Messages API web fetch tool she declares:

- `web_fetch_20260209` has neither `use_cache` nor `response_inclusion`.
- `web_fetch_20260309` adds `use_cache`, an optional boolean for bypassing cached content.
- `web_fetch_20260318` has both `use_cache` and `response_inclusion`, which can drop result blocks that a completed `code_execution` call consumed in the same turn.

She needs both, so she changes the type and keeps the name:

```json
{
  "type": "web_fetch_20260318",
  "name": "web_fetch",
  "use_cache": false,
  "response_inclusion": "excluded"
}
```

Live scores change rapidly, which is one of the two cases that justify `use_cache: false`. The other is a user explicitly asking for fresh content.